For weeks, Tobias, a doctoral student in history, asked Claude about his thesis in standalone chats. He has since created a private project for the thesis, and his earlier conversations about archives and chapter outlines sit outside it. He wonders whether they have to stay there.

They do not, provided his plan qualifies. The Claude changelog states: "You can now move your own chats into your private projects, in beta on Pro, Max, and Ultra plans." The sentence defines both ends of the move. What moves is a chat of the user's own, and where it goes is one of that user's private projects. Tobias's thesis chats are his and the thesis project is private, so he can move those chats into it.

Moving chats this way is a beta feature, available on the Pro, Max, and Ultra plans.